**Where a background fork shows up, and for how long**

A row that lingers for 30 seconds below the Claude Code prompt belongs to a fork that failed or that you stopped, which matches how other background subagents are treated. A successful fork has its row removed, and its result is delivered as a message in your main conversation. Forks, the subagents that inherit the whole conversation, work in the background so you can carry on. The place to watch them is the panel under the prompt input, which lists the main session and each fork.